**`PromptMessage` (MCP 2026-07-28)**

`PromptMessage` describes a message returned as part of a prompt in Model Context Protocol (MCP) version 2026-07-28. It has two fields, both required: `role`, of type `Role`, and `content`, of type `ContentBlock`. The type is similar to `SamplingMessage`, with the addition that it supports embedding resources from the MCP server. These objects fill the `messages` array of `GetPromptResult`, the result of `prompts/get`.

```ts
interface PromptMessage {
  role: Role;
  content: ContentBlock;
}
```